The native mobile wrapper is a Zoom Virtual Agent scenario for Android and iOS, described by the virtual-agent skill in the Zoom plugin, a partner-built Claude plugin in the anthropics/knowledge-work-plugins repository. The skill recommends three steps. The app hosts the campaign URL in a WebView or WKWebView, the components that display web content inside an app. It injects customer context, such as `language`, name and profile fields. Finally, it routes exit and handoff messages into native app state.